**Q: My plan is to deploy Claude in Microsoft Foundry as US Data Zone Standard and sort out hosting afterward. Are those two settings independent?**

They are linked. Claude in Microsoft Foundry comes in two deployment types, Global Standard and US Data Zone Standard, and in two hosting options, which describe whose infrastructure runs inference: Hosted on Azure or Hosted on Anthropic.

| Hosting option | Deployment types |
| --- | --- |
| Hosted on Azure | Global Standard, US Data Zone Standard |
| Hosted on Anthropic | Global Standard |

Choosing US Data Zone Standard therefore decides the hosting for you, because only Hosted on Azure offers it. Global Standard leaves both hosting options open. Check your model too, since Hosted on Azure carries some Opus, Sonnet, and Haiku models and not every Claude model on Foundry.